Claude Haiku 5.5 has two thinking-related behaviors that affect how an application handles its responses. First, thinking text is omitted by default, and setting `display: "summarized"` shows summaries. Second, the model uses preserved thinking: if earlier turns of a conversation are edited, thinking blocks that the application replays become invalid. Preserved thinking is a breaking change for code written for Claude Haiku 4.5.